**We moved to a different Claude model, kept the same prompts, and output token usage went up. The replies don't look longer. What happened?**

Check whether the new model has thinking always on. A Claude API workload that previously ran without thinking can bill more output tokens after moving to such a model, which would fit the pattern you describe.

Turning thinking off may not be an option, as some current models answer a disabled or budgeted `thinking` configuration with a 400 error. On always-thinking models, the effort parameter is the main control over thinking spend. Sweep effort levels on your eval and compare cost per completed task. Avoid tightening `max_tokens`, which cuts responses off without shortening the reasoning.